`client.on()` and `client.off()` are the event methods of a Zoom Meeting SDK Web Component View client, the instance created with `ZoomMtgEmbedded.createClient()`. `on()` subscribes a callback to a named event, and `off()` unsubscribes it. Both take the event name first and the callback second, as the Component View skill of the partner-built Zoom plugin in anthropics/knowledge-work-plugins shows.

```javascript
// Subscribe
client.on('event-name', callback);

// Unsubscribe
client.off('event-name', callback);
```